**Writing one Claude Code rule that covers every use of a tool**

To cover every web fetch request with a single Claude Code permission rule, write `WebFetch`. Every Bash command is covered by `Bash`, and every call to the `Read` tool by `Read`. What these share is the absence of parentheses: each is a bare tool name. That is the `Tool` format, one of the two formats that permission rules follow, the other being `Tool(specifier)`.